**Q: When exactly does Claude Code make a checkpoint, and is there a cap on how many it holds?**

A new checkpoint (a restore point for files Claude edits) is created each time you send a prompt that starts a turn. What gets tracked are the changes made through Claude's file editing tools.

There is a cap on the file side: within one session, Claude Code holds file snapshots for the 100 most recent checkpoints. In a long session with more than 100 turns, the oldest checkpoints no longer have file snapshots behind them, so plan to rewind code within that window of 100.